**I'm new to this. We serve Claude inside our app, and I can't tell when it makes sense to set up Enterprise Frontier Safeguards for our customers.**

Look at what your customers are asking for. Enterprise Frontier Safeguards (EFS) puts customer safety data in a bucket that you or the customer holds, and offering it to customers is in beta. Three situations call for it:

1. Your customers want Claude models that require 30-day data retention.
2. Your customers want a say in who holds their safety data.
3. Your customers want the findings of safety monitoring reviewed by your team or their own team instead of Anthropic's.

All three concern customer traffic. For work done by your own team, there's a different route: getting EFS for your internal organization.